**Progress updates on Claude Opus 5.6, Claude Sonnet 5.6 and Claude Sonnet 5.5**

Progress updates, a Claude API beta feature, are notes written before tool calls and delivered as `thinking` blocks. On Claude Opus 5.6, Claude Sonnet 5.6 and Claude Sonnet 5.5, length decides which notes qualify. A note that runs longer than a sentence or two is a progress update. A shorter remark stays in a `text` block, so notes from these three models can arrive in either block type.